Which two models should a crossword publisher pick when one writes the clues and another advises it? The publisher's Go developer wants a known pairing to start from instead of trying combinations until a request is accepted.

The feature is the advisor tool (beta) on the Claude API, a server-side tool that names a second model, the advisor, alongside the request's top-level model, the executor. The Go SDK example for this tool pairs `claude-sonnet-5-6` as executor with `claude-opus-5-6` as advisor. In `anthropic.BetaMessageNewParams`, that looks like this:

```go
Model: "claude-sonnet-5-6", // executor
Tools: []anthropic.BetaToolUnionParam{
    {OfAdvisorTool20260301: &anthropic.BetaAdvisorTool20260301Param{
        Model: "claude-opus-5-6", // advisor
    }},
},
Betas: []anthropic.AnthropicBeta{anthropic.AnthropicBetaAdvisorTool2026_03_01},
```

Any later change to either name has to respect the tool's rule. The advisor model must be >= the executor model, or the request returns 400.